**What happens in the sample policy when a URL is malformed or full of backslashes?**

Backslashes get converted first. A browser interprets `\` as `/` in a web URL, so the example URL policy for the beta SDK browser toolset makes the same substitution before parsing. In Python, a `ValueError` from `urlsplit` leads to rejection:

```python
from urllib.parse import urlsplit

try:
    parts = urlsplit(with_scheme.replace("\\", "/"))
except ValueError:
    return False
```

TypeScript relies on `URL.parse`:

```typescript
const parsed = URL.parse(withScheme.replaceAll("\\", "/"));
```

`with_scheme` (`withScheme`) is the URL after `https://` has been added where no scheme was present. The example isn't production grade. A policy you deploy has to parse each URL as the browser would, and a plain string split to find the hostname doesn't meet that bar.